Gaps in a time series are one thing to look for when profiling a date or timestamp column. The same profile records the earliest and latest date, the null dates, the distribution of values by month or week, and any future dates if those are unexpected. These temporal checks are specified by `/explore-data`, the dataset profiling skill in the data plugin of Anthropic's knowledge-work-plugins GitHub repository.